"What can Claude use in our channel right now?" comes up weekly among the shift planners at a glass factory. A Python developer wants a short command that answers it.

The planners' channel uses a Claude Tag Bundle, which gives Claude tools in Slack and loads plugins into its sessions. In the Python SDK, a Bundle's plugins live under `client.beta.organization.claude_tag.bundles.plugins`. Calling `retrieve` with the Bundle ID gets the list:

```python
client = anthropic.Anthropic()

result = client.beta.organization.claude_tag.bundles.plugins.retrieve(
    "capp_011CZkZjLP1cWxj5EtMmdgbq"
)

for plugin_id in result.plugin_ids:
    print(plugin_id)
```

Reading needs an Enterprise Admin API key with `read:claude_tag`. The companion method, `update`, takes the Bundle ID and a complete `plugin_ids` list, which replaces the old one, and it needs `write:claude_tag`. The Claude Tag API is in beta and restricted to Claude Enterprise organizations.